A portfolio administrator has two chores this week: check the firm's staking positions and clean up tokens that have not been verified. Both can be done from the TRES Finance Asset Balances report (API type `RAW_BALANCES`). For the staking position check she filters the Balance State column, and for the unverified token cleanup the report provides an Is Verified column.

Its key columns also include Amount (T), Fiat Value ($), Unit Price ($), Cost Basis ($), Unrealized Gain ($) and Reconciliation Status. The TRES Finance Report Catalog lists further uses: portfolio overview, wallet audits and cost basis review. Historical balance lookup is possible too, but it requires Time Capsule, an option that reconstructs balances at a past date when it is enabled for the export.